Ingrid manages developer laptops at a manufacturing firm. She restricted which providers Claude Code may use in two places, once in the policy delivered from claude.ai and once in a file on each machine. The lists differ, and she is guessing at the outcome from how other managed keys behave.

That guess is unsafe. By default Claude Code takes most managed keys from one selected source, and some keys have cross-source rules, such as `env`, which merges per variable. The `allowedProviders` setting has its own rule for how a list set on the machine combines with a server-managed list. The Scope note in the key's settings reference entry states that rule, and Ingrid should read it before deploying both lists.

She also needs to check the fleet's versions, because this requires Claude Code v2.1.285 or later.